Three things combine to set a firm's tier standing in Anthropic's Claude Partner Network: its certified practitioners, its deployed customers and its public customer references. As of July 23, 2026, the next network-wide review of the criteria was scheduled for October 1. A firm needs 15 public customer endorsements, 100 customers across three regions and 1,000 certified practitioners for the highest tier, Global Premier.